A code generator at a weather-alert company emits client setup for several languages from one template. The template has two switches, "use an API key" and "use a named AWS profile", and its maintainer needs the exact spelling of each for Claude Platform on AWS.

In the beta SDK client, the base names are `api_key` and `aws_profile`, as in Python. The other spellings are:

| SDK | API key | Named profile |
| --- | --- | --- |
| TypeScript, PHP | `apiKey` | `awsProfile` |
| Go | `APIKey` | `AWSProfile` |
| Java | `.apiKey()` | `.awsProfile()` |
| C# | `AwsClientOptions.ApiKey` | `AwsClientOptions.AwsProfile` |
| Rust | `Auth::ApiKey` | `Auth::Profile` |

The API key option sends an `Authorization: Bearer` header, while the profile option signs requests with AWS SigV4. The API key ranks first in the client's credential order, ahead of the named profile.